**`serverCommand` for a plugin's local MCP server**

A `serverCommand` entry in the `allowedMcpServers` list on the Enterprise Admin Console's **Claude Code** page can allow a plugin's local MCP server. The command needs the full path to the plugin's folder, which is in each developer's home folder by default. On macOS and Linux, the path begins with `${HOME}`. On Windows, it uses forward slashes and begins with `C:/Users/${USERNAME}` if that's the exact name of the home folder. An entry that uses `${CLAUDE_PLUGIN_ROOT}` doesn't match. Because the path contains the plugin's version, the administrator updates the entry whenever the plugin updates.